**Before opening a ticket about grant_required**

Question: I'm about to email Anthropic because attaching our bucket returns `grant_required`. Anything on our side to rule out first?

Answer: Yes, the terms. Check that an Organization Admin has accepted the EFS and Enterprise Data Controls terms (EFS is Enterprise Frontier Safeguards, which is in beta). The 400 error with `grant_required` on the Admin API's External Storage attach request means Anthropic's approval for customer-owned storage doesn't cover that workspace. With the terms accepted, ask your Anthropic account team to have the workspace approved, then send the request again. A new approval can take a short while to reach the API, so a request sent right after it can still return `grant_required`. Resend it, and go back to the account team only if it keeps happening.